**Q: Surely I still have to tell Claude Code "now run my verification skill" after every refactor?**

No, you don't need to invoke it. A skill is a folder with a `SKILL.md` file, and the description in that file acts as the trigger. When Claude finishes a change such as a refactor and that change matches the description, the verification skill fires on its own. From then on it walks through the same steps each time, with no prompt from you.

One limit to keep in mind: a skill is still an instruction that Claude follows. A rule Claude must never be able to skip belongs in a hook, which is code that actually runs.